No filters, no skipped pages, and still one entry is absent: a parking-payments startup's collector never logged a colleague's sign-off on a recommended setting. The collector reads every activity type in the Compliance API Activity Feed, and each run sets `created_at.gte` to the point where the previous run stopped.

That forward-only design explains the gap. A Security posture activity (type `org_security_control_attestation_updated`) can become queryable later than the feed's usual 1-minute indexing lag, carrying a `created_at` that is already in the past. By then the collector has moved beyond that timestamp. Reading the unfiltered feed offers no protection, since any integration that asks only for newer activities, by cursor or by advancing timestamp, misses the late one.

The fix is to re-read the last 4 hours on every run, re-read 15 days once a day, and drop any `id` already stored.